`--raw-output` is an option of the `ant` CLI, Anthropic's command-line tool, that prints raw strings, meaning strings that are not formatted as JSON. It was added in version 1.3.0, released on 2026-04-23. The option has a long form and an equivalent one-letter short form:

```
--raw-output
-r
```